Part of a drone roof-inspection reporting service runs on the Claude API, and part runs on Microsoft Foundry. Both organizations are linked in Anthropic's Verification Portal. The technical lead wants to be sure that a single acceptance of the no-retention terms will reach the Foundry side.

Coverage depends on two properties of each linked organization. Accepting the **Platform Zero Data Retention terms** in the Claude API organization covers a linked organization only if it's set to **Customer use** and isn't HIPAA-ready. Being linked isn't sufficient.

For an organization on a cloud platform, the company asks its Anthropic account team to check the **Customer use** setting. The lead's message to the account team therefore names the Microsoft Foundry organization and asks them to check that setting. If it isn't set to **Customer use**, the acceptance doesn't cover it.